**Starting tests and waiting in the same response**

Take a Claude Messages API response that calls `wait` and `run_tests` together while nothing else is active. An answer to `wait` written before the tests start would read "No call is running.", which would be out of date a moment later. Anthropic's Python example for async tools avoids this: it launches the tests first, finds a running call, and replies with the "No news." text. The ordering comes from skipping `wait` on the first pass over the calls and answering it in a separate pass afterward:

```python
for call in calls:
    if call.name == "wait":
        first_results.append(
            {
                "type": "tool_result",
                "tool_use_id": call.id,
                "content": wait_answer,
            }
        )
```